A pet-grooming booking product has a Claude workspace called "pilot" that dates from its first month. The company's own servers no longer use it, and someone opens a ticket to archive it.

One check belongs on that ticket first. The salons pay for their usage through Linked billing on Claude Platform, each with an OAuth access token that bills only that salon. Requests made with such a token run in the workspace set as the OAuth app's default. Archiving that workspace revokes every token in it. If "pilot" is still the app's default, archiving it would revoke the salons' tokens there, however quiet it looks from the company's own traffic. The engineer looks up the app's default workspace before approving the ticket. Claude Platform OAuth is a Beta Service, so this behavior can change during the beta.